Someone writing the stream handler for a used-car negotiation trainer compares one field against `"thinking"` in one place and `"thinking_delta"` in another, and has lost track of which value lives where.

In a Claude stream read through the Anthropic Python SDK, two event types hold two separate fields. A `content_block_start` event opens a block and names its kind in `event.content_block.type`, for example `"thinking"` or `"text"`. A `content_block_delta` event brings an incremental piece and names its kind in `event.delta.type`. A `text_delta` has its content in `event.delta.text`, and a `thinking_delta` has it in `event.delta.thinking`. Inside a `with client.messages.stream(...) as stream:` block, check `event.type` first:

```python
for event in stream:
    if event.type == "content_block_start":
        print(event.content_block.type)
    elif event.type == "content_block_delta":
        if event.delta.type == "text_delta":
            print(event.delta.text, end="", flush=True)
        elif event.delta.type == "thinking_delta":
            print(event.delta.thinking, end="", flush=True)
```

Thinking text is empty by default on Opus 4.7+, Sonnet 5+, Fable 5/5.1/5.2 and Mythos 5/5.1/5.2, unless `thinking` includes `"display": "summarized"`.